**Letting Claude discover tools during a conversation**

An application can have Claude find capabilities on demand instead of relying on definitions loaded up front. Claude describes what it needs through one search tool, the application compares that description against its tools by semantic search, and the matching tools come back ready for immediate use. Each call to a discovered tool is run by the application, and the exchange goes on until Claude reaches its final answer. The search tool is named `tool_search`, and this five-step flow, in which it is meant to be Claude's only starting tool, comes from the Python Claude Cookbook recipe "Tool search with embeddings" (November 24, 2025).